**Renamed or rewritten Claude Code settings profiles in the compliance feed**

When a Claude Code managed-settings profile gets a new name or a replacement settings document, the change shows up in the compliance activities that the Claude API lists at `GET /v1/compliance/activities`. A reader of that entry learns which profile changed and at which version, but cannot see the settings themselves, because the document is left out of the activity record. The entry's object is `OrgClaudeCodeManagedSettingsProfileUpdated`, and its `type` value is `org_claude_code_managed_settings_profile_updated`.